Marta runs a small bakery and keeps her savings in a brokerage account at Interactive Brokers. She would rather ask about her investments in ordinary sentences than hunt through menus after a long shift, and she wonders whether Claude can work with that account.

The Claude marketplace has a listing for this, called Interactive Brokers (IBKR), with the tagline "Trade, invest, analyze, and manage global markets." It lets a user connect an Interactive Brokers account to Claude and manage the portfolio through natural language, meaning questions and requests written the way a person normally speaks.

To begin, Marta goes to the Interactive Brokers (IBKR) listing, uses its "Add to Claude" button, and connects her account. From then on she can manage her portfolio by writing to Claude in plain words.